**Decision guide: naming routes in a server certificate for a Claude Enterprise MCP tunnel**

This guide is for teams that issue the server certificate for an MCP tunnel in Claude Enterprise themselves. If you don't issue it, the server certificate requirements don't apply to you.

The Subject Alternative Name (SAN) lists the DNS names that the certificate covers, and two forms are accepted.

*One wildcard.* The entry `*.<your-tunnel-domain>` covers all routes on the tunnel. A team that expects to grow from two routes to ten can pick this form and keep a single entry.

*One name per route.* The SAN carries a DNS name for each route's hostname. With three routes, all three hostnames appear. A fourth route would need its name listed too, so the certificate has to be issued again to include it.

Whichever form you pick, each certificate you issue has to pass the other checks:

- **Signer.** The signature comes directly from a certificate authority (CA) that is active on the tunnel. Active means added, not revoked, and not expired.
- **Link to the signer.** The `AuthorityKeyIdentifier` extension is present, and its value matches the `SubjectKeyIdentifier` of that CA.
- **Files.** The certificate is `tls.crt` and the key is `tls.key`. Both use PEM encoding.
- **Key.** It has no passphrase. It is either RSA with 2,048 bits or more, or ECDSA on the named curve P-256, P-384, or P-521.
- **Purpose.** `ExtendedKeyUsage` is optional. If your issuing profile adds it, `serverAuth` must be among its values.
- **Dates and signature.** The certificate is within its validity period and is signed with SHA-256 or stronger.